A tour guide leading a small group across India wonders whether rail answers in a chat will arrive only as paragraphs of text. The RailCore connector, which answers Indian Railways questions in Claude, also displays cards. There are cards for the live train on its route, the station board, trains between stations, a seat calendar, the coach order and the user's own trip.

For the guide, the trains-between-stations card and the seat calendar suit the planning stage, while the coach order and the live train on its route are useful on the travel day. The live position can lag by a few minutes, and every RailCore answer says when it was last updated.